**Q: `sonnet` errors out in Claude Code since updating. I turn thinking off via `CLAUDE_CODE_EXTRA_BODY`. Related?**

Directly related. Claude Code 2.1.354 (December 21, 2026) listed this as a breaking change to `sonnet`. Claude Sonnet 5.6 gives an error if the environment variable `CLAUDE_CODE_EXTRA_BODY` sets thinking to `disabled` or to `between_tools`.

There are two fixes. You can drop the thinking setting from `CLAUDE_CODE_EXTRA_BODY` and carry on with Sonnet 5.6. You can also pin Claude Sonnet 5.5, which accepts `between_tools`. The release named only `between_tools` as a value that Sonnet 5.5 accepts, so pinning is the clear route for people who depend on that value.